A cost spreadsheet for a hotel-review sorting agent was filled in when Claude Sonnet 5.5 launched. It holds one hard-coded percentage for the discount on reused context, and the developer is about to copy it to other models.

The saving from prompt caching on the Claude API follows the cache-read price, which differs by model and can change. Anthropic's triage sessions on Claude Sonnet 5.5 (5-minute cache, no pauses) show the effect on identical token counts. At list prices as of October 12, 2026, with cache reads at $0.10 USD per million tokens, caching saved 86%, a factor of 7.3, compared with billing every input token at the input price. At the launch cache-read price of $0.20 USD per million tokens, the saving was 82%. The spreadsheet should take each model's current cache-read price as an input and multiply it by recorded token counts.